On a whiteboard at a small accounting-software company, a developer sketches four boxes for an assistant that reconciles spreadsheets: its personality and abilities, each running job, the machine setup, and the machine itself. She wonders how many of these she has to design from scratch.

Claude Managed Agents is organized around the same four ideas. The Agent, at `/v1/agents`, is the saved and versioned definition of capabilities and persona. The Session, at `/v1/sessions`, is one stateful interaction with that agent. The Environment, at `/v1/environments`, is the template used to provision containers. The Container is the isolated compute instance where tools execute, and it is the only one of the four without an endpoint of its own. Her reconciliation app therefore calls three endpoints, beginning with `POST /v1/agents`, while the agent reaches the container through tool calls.